A wedding florist's ordering agent starts each conversation knowing nothing about returning couples. Its developer, who builds on Claude Managed Agents (Anthropic's fully managed agent harness, in beta), wants it to remember them now, and expects the remembered notes to need tidying after a busy season.

Two features apply, with different access rules.

Memory for Claude Managed Agents entered beta on April 23, 2026. It used the standard `managed-agents-2026-04-01` header, which every Managed Agents endpoint already required, so the developer can begin without a new header.

Dreams followed on May 6, 2026 as a research preview. A dream reads a memory store alongside past session transcripts and produces a reorganized output memory store. Dream endpoints were gated by their own beta header, `dreaming-2026-04-21`, and access had to be requested at https://claude.com/form/claude-managed-agents. The developer adopts memory first and submits that form for the later cleanup.